Workflow Builder for GoHighLevel is a plugin in the Claude marketplace, listed at claude.com/marketplace/plugins/workflow-builder-for-gohighlevel. Its listing names three jobs. The plugin explains in plain words what a user's GoHighLevel automations do, it finds mistakes in them before customers do, and it turns a simple description into a ready workflow. The work is split across skills such as explain-automations, audit-automation and design-automation.